**Keeping a credentials file that uses an organization's own host**

Some Google credentials files name the organization's own host in `token_url` or `service_account_impersonation_url`, and Claude Desktop on 3P refuses them from version 18.57950.2 with `This Google credential was refused`. One remedy keeps the file and lists the host in the Claude Code managed settings on the device. Because new managed settings can replace Claude Desktop's policy, sandbox included, the change should follow the steps titled **Add a key to Claude Code managed settings**. The host is added under `env`, to `CLAUDE_CODE_GOOGLE_CREDENTIAL_HOSTS`.